**Inline agent (Claude Managed Agents)**

An inline agent is an unsaved agent in Claude Managed Agents (beta). The agent that the session runs defines it at the moment of handing out work, or a workflow does. It uses the model, tools, MCP servers, and skills of the session's agent. A dynamic workflow, the program an agent writes to run many agents in the background, writes a system prompt for each inline agent that it defines. The `inline_agents` setting belongs to the `multiagent_20261001` type, which is not available on Amazon Bedrock.